Lucía maintains an open source mapping library and wants contributors to share one tool connection in Claude Code. She has an empty editor tab open and is trying to guess what the shared configuration file should look like.

She doesn't need to write it by hand. Adding an MCP server, which connects Claude Code to an external tool, at project scope makes Claude Code create `.mcp.json` at the project root automatically, or update the file if it is already there:

```bash
claude mcp add --transport http shared-server --scope project https://example.com/mcp
```

The file follows a standardized format:

```json
{
  "mcpServers": {
    "shared-server": {
      "type": "http",
      "url": "https://example.com/mcp"
    }
  }
}
```

Here `shared-server` is the name given in the command, and `type` and `url` reflect the transport and address. Lucía then checks `.mcp.json` into version control so contributors receive it.